**`RemoteTrigger` calls and allow rules**

`RemoteTrigger` tool calls that create, change, or run a cloud scheduled task can't be approved by any allow rule in the Claude Agent SDK. Each such call that reaches the `canUseTool` callback has to be allowed or denied by the app there. Not all of them get that far: `bypassPermissions` mode approves these calls before the callback runs, and the classifier used by auto mode can approve them as well.